**How does the Zoom plugin's Node transcription proxy get an uploaded recording over to Zoom Scribe? Does it write it to disk first?**

It keeps the upload in memory. The Fast Mode Node Example in the Zoom plugin's scribe skill configures `multer` with `multer.memoryStorage()` and exposes a `POST /transcribe` route that accepts one upload through `upload.single('file')`. When a file is present, the handler forwards it to Zoom Scribe as multipart `FormData` with two fields. The `file` field is a Blob made from the upload's buffer, carrying the original filename. The `config` field holds the transcription settings object as a JSON string:

```js
const form = new FormData();
form.append('file', new Blob([new Uint8Array(req.file.buffer)]), req.file.originalname);
form.append('config', JSON.stringify(config));
```